If a Java process restarts without saving the ID of the Message Batch it submitted, the developer needs a way to see batch IDs again, since retrieving or canceling a batch takes its ID. Message Batches are Claude's asynchronous groups of Messages API requests. One statement in the Claude Java SDK prints the ID of each batch, by combining `list()` with `autoPager()` and `forEach`:

```java
client.messages().batches().list().autoPager().forEach(b -> System.out.println(b.id()));
```